**Is there a valid range for `budget_tokens` on Claude Opus 5.6?**

*My 10000 gets rejected, so I figure the limits moved. What number should I try?*

No number works. Claude Opus 5.6 returns a 400 error for any request with `thinking: {"type": "enabled", "budget_tokens": N}`. Effort levels, which control how much the model thinks, take the place of the budget. In the Python SDK, a call to `claude-opus-4-6` with `thinking={"type": "enabled", "budget_tokens": 10000}` becomes:

```python
client.messages.create(
    model="claude-opus-5-6",
    max_tokens=16000,
    thinking={"type": "adaptive"},
    output_config={"effort": "medium"},
    messages=[{"role": "user", "content": "..."}],
)
```

The `medium` level here is a starting point, not a conversion of 10000. The other levels are `low`, `high`, `xhigh` and `max`, so test several on your own tasks.